# Two vendors, four customers each: a comparison on Claude Platform

Larkspur and Ostrava Labs both offer Enterprise Frontier Safeguards (EFS) on Claude Platform to their own customers, known as end customers. Each has four of them. Larkspur's offering is classified as promptable and Ostrava's as non-promptable, and that difference changes both the eligibility check and the number of user profiles.

**Larkspur (promptable).** EFS can go only to end customers who are eligible when Larkspur first serves them, so all four are checked, and all four pass. Three use the product themselves and get one user profile apiece. The fourth serves Claude to its own customers and gets two. Larkspur ends up with five profiles.

**Ostrava Labs (non-promptable).** On Claude Platform, all four end customers can be served. Three of them need no eligibility check and fit under one profile marked as non-promptable. The fourth stores its own safety data and reviews its own Safety Cases, which brings two requirements together. It must be eligible, and it cannot sit under the shared profile, so Ostrava creates a separate one for it. Ostrava ends up with two profiles.

| | Larkspur | Ostrava Labs |
|---|---|---|
| Classification | Promptable | Non-promptable |
| Customers who must be eligible | 4 | 1 |
| User profiles | 5 | 2 |

If a second Ostrava customer also stored its own safety data and reviewed its own Safety Cases, it would need to be eligible and would need a separate profile too. The two such customers could not share one between them, so the total would be three.